**Is there a switch to disable SSH sessions in Claude Desktop completely?**

Use the host allowlist with nothing in it. Set `sshHostAllowlist` in Claude Code's managed settings to an empty array:

```json
{
  "sshHostAllowlist": []
}
```

Do this in every managed source. If you deliver server-managed settings, that means setting it there and on each user's computer, because with a list that exists only in server-managed settings Claude Desktop can allow any host while it doesn't have your organization's settings. The key affects Desktop only; the Claude Code CLI and IDE extensions don't read it. These steps are for users who sign in with a Claude account. With a third-party provider, SSH sessions are already off by default.